A $50,000 SAFE Note investment came from Camelback Ventures, one of three accelerators that accepted the same startup serving nonprofits. The Blackbaud Social Good Startup Program and the AWS/Deloitte Social Entrepreneur Accelerator were the other two. The company admitted to all three was Kindora, co-founded by Justin Steele and Karibu Nyaggah, which uses Claude to help nonprofits find funders worth approaching.